**Beta flag and version string for deleting a Managed Agents session resource?**

Send these two headers with `DELETE /v1/sessions/{session_id}/resources/{resource_id}`:

```
anthropic-version: 2026-10-21
anthropic-beta: managed-agents-2026-04-01
```

That pair is what Anthropic's examples use for the Delete Session Resource endpoint, which is part of the beta Claude API. The values are identical in all three examples: the direct Claude API at `api.anthropic.com`, Claude Platform on AWS, and Google Cloud (Anthropic managed). The two dates differ and are easy to swap by accident: `2026-10-21` goes in `anthropic-version`, while `2026-04-01` is the end of the beta name `managed-agents-2026-04-01`.